**Worked example: reading the four stakeholder analyses**

The parallelization example in the Claude Cookbook notebook "Basic workflows" (December 19, 2024; Python sample code, not production code) sends one prompt and four inputs through concurrent LLM calls. Comparing inputs with the recorded sample output shows which parts tracked the input and which parts varied. The observations cover that single run, and the example's code names no model.

Take the Employees input, one of four multi-line strings that pair a group name with three bulleted concerns:

```python
"""Employees:
    - Job security worries
    - Need new skills
    - Want clear direction"""
```

Its analysis contained three prioritized sections: "Priority 1: Job Security Concerns", "Priority 2: Skills Gap & Development" and "Priority 3: Strategic Direction & Leadership". Each section listed impacts and then recommended actions, such as conducting a skills gap analysis.

The Customers input lists "Price sensitive", "Want better tech" and "Environmental concerns". That analysis ranked price sensitivity and technology demands as high priority and environmental consciousness as medium priority, with actions such as introducing tiered pricing options. The Investors and Suppliers analyses were likewise tailored to their groups.

Layout told a different story. All four calls carried the identical instruction to format with "clear sections and priorities", yet the structures differed:

| Group | Priority headings | Timeline ranges (months) |
|:--|:--|:--|
| Customers | High and medium | 0-3, 3-12, 12+ |
| Employees | Priority 1/2/3 | 0-3, 3-6, 6+ |
| Investors | Priority 1/2/3 | 0-6, 6-18, 18+ |
| Suppliers | High and medium | No month ranges |

Two heading schemes and three sets of time ranges came from one prompt. A reader placing the analyses side by side cannot treat the shared labels as equivalent: "Long-term" began at 6 months for Employees, 12 months for Customers and 18 months for Investors.